Ingrid, an account manager designing a training exercise, is frustrated. Her agent keeps calling a customer healthy, no matter how she rewrites the prompt, even though in her story the customer's sponsor has left. Then she searches her sample files and finds that the departure appears nowhere in them.

In Anthropic's agent-sdk-workshop repository, the edge case of a breakout (a workshop agent for one use case) has to be encoded in its mock data, the JSON files in the breakout's `data/` directory. The edge case is the judgment test, where the obvious answer is wrong and a well-prompted agent notices. For a test like "account looks healthy but sponsor left", the sponsor's departure needs to be findable in the interaction history. Ingrid's fix is to add that departure to the interaction records, then rerun her prompts.